**What Claude Code does when settings fail to load after gateway sign-in**

An in-place restart followed by a resumed conversation is how Claude Code recovers when it can't load an organization's managed settings right after a Claude apps gateway sign-in. Where restarting isn't possible, such as in a background session, the session ends while the sign-in survives. Claude Code also names the cause of the failure, and the wording the developer sees is `couldn't load your organization's managed settings`.